**Running commands on a Windows SSH host from the Code tab**

When Claude Desktop's Code tab is connected over SSH to a Windows remote machine, you may find no built-in place to type commands. You have two workarounds: connect with `ssh` from a terminal of your own, or have Claude run the commands for you. A similar gap can occur in some WSL sessions. Outside these exceptions, local and SSH sessions both include the feature in question, the integrated terminal.